The Claude for Nonprofits plugin, released by Anthropic on October 26, 2026, is installed automatically for nonprofits on Claude Team and Enterprise plans, and it comes at no additional cost. Anthropic's recommended first step is to ask Claude to map where the organization keeps its information. That step comes first because the other skills in the plugin build on the resulting map.